**Working log: two pilot rounds for a Claude chart generator**

This imagined log tracks an engineer using the `/claude-api build-eval` workflow on an app that turns tables into SVG charts with captions. A pilot is a handful of graded cases shown to the app's owner so that the grading method can be approved.

**Setup.** I wrote five pilot cases into `.claude/hillclimb/<flow>/baseline/`, as rows in `results.jsonl` plus a `traces/<id>_rep0.json` file for each. The full runner uses this same shape. I ran the report builder on the flow directory and got `report.html` with the full viewer.

**Held the sign-off request.** The charts were not visible yet, and the owner cannot approve grades on output she hasn't seen. I filled the `attachments` slots so the SVGs render in the Transcripts tab.

**Round one.** She clicked into each case on that tab. It showed the system prompt, every tool call with its result and the model's response, alongside the grade and the judge's reasoning. I asked whether she would have scored anything differently, whether something important went unmeasured, and whether anything was penalized that she didn't mind. She disputed one case, where a long caption failed a length cutoff although it was the only complete one. A single disagreement means the rubric is not ready.

**Revision.** Her real preference was a tradeoff: shorter captions are better, provided completeness doesn't suffer. The pass/fail cutoff had erased that shape, so I replaced it with a continuous measure. We can still apply a threshold to it later.

**Round two.** I showed a fresh batch. Her judgment matched the grader on every case, and she gave an explicit yes to this version. Had she disagreed again, another revision and another batch would have followed.